**Does `acme-corp/*` match the same sources in Claude Code's marketplace allowlist and blocklist?**

No. That `github` owner wildcard (Claude Code v2.1.223 or later) is narrower in the allowlist than in the blocklist.

In `strictKnownMarketplaces`, the allowlist, it matches only a source written as `owner/repo`. A git URL that clones the very same repository doesn't count as a match. The owner name is also compared case-sensitively, so the letter case has to agree with your entry.

In `blockedMarketplaces`, the blocklist, the wildcard matches any spelling of the source, git URLs included when they resolve to the same github.com repository. There the owner comparison ignores case, so changing the capitalization or switching to a URL doesn't get around the block.